**`Didn't start session <id>` with `(its folder was picked on claude.ai)` in Claude Code**

Claude Code can show `Didn't start session <id>` followed by `(its folder was picked on claude.ai)`, where `<id>` stands for the session's identifier. A session title that starts with `Couldn't start —` and mentions a picked folder is handled the same way. If the message or title names a fix, follow that fix. If it names none, start a new session without picking a subfolder.